**Unreliable clicking or typing on macOS 27.3 or later**

If Claude fails to click or type dependably during computer use in the Claude Code CLI (a public beta for Team and Enterprise) on macOS 27.3 or newer, one known cause is having picked **Choose Apps** while granting Accessibility. The fix is to take the terminal app out of the list, re-add it using **+**, and click **Override System Protections**. Be aware that this option gives the terminal app control over the entire Mac. The list is found at **System Settings > Privacy & Security > System & App Protection Override**.